A vendor-link approval from Anthropic has a fixed scope: it covers the company's internal use of Claude through the software vendor's product and nothing beyond that. The application asks the company to confirm this. Enterprise Frontier Safeguards (EFS), currently in beta, has a matching limit of its own. EFS is for the organization's internal use only, and the exception is a company that Anthropic approves to offer EFS to its customers.